**When does the mode in a subagent's `AgentDefinition` actually count? I'd like one helper on `bypassPermissions` while the main agent stays in `default`.**

In the Claude Agent SDK, a subagent runs in the mode from its `AgentDefinition` when the main session is in `default` or `dontAsk` mode. Your particular plan hits one of two exceptions, though:

- Claude Code never applies a `"bypassPermissions"` value from the subagent's definition. This exception requires Claude Code v2.1.267 or later.
- An `"auto"` value is applied only when auto mode is available to that subagent.

A value such as `permissionMode: "acceptEdits"` does apply under a `default` main session. If the main session is in `plan`, `acceptEdits`, `auto`, or `bypassPermissions`, the subagent inherits that mode instead.